`graph_client_id` is a key in the Claude Outlook add-in manifest that holds the client ID of an organization's own single-tenant Entra app. It serves organizations whose policy forbids consenting to a third-party app. That app needs five delegated permissions with admin consent granted: Mail.ReadWrite, Calendars.Read, People.Read, User.Read and offline_access. When the key is left unset, the add-in uses Anthropic's multi-tenant app.

```
graph_client_id=<your-app-guid>
```